**Is the `cumulative` diff on a hillclimb variant just every round's patch glued together?**

No, it is recomputed from snapshots and compares vN directly with the baseline. The patch-based one is `incremental`, which comes from `change.patch` and compares vN with vN-1. For `v4`, then, `incremental` shows the step from `v3`, and `cumulative` shows the total distance from the baseline. In the `hillclimb/v2` `state.json`, both arrays sit under `Variant.diffs` and hold the same kind of entry, a relative path plus a unified diff:

```ts
diffs?: {
  incremental: [{ rel_path: string, unified_diff: string }],
  cumulative:  [{ rel_path: string, unified_diff: string }],
}
```